**Incident timeline: a suspected intruder in an Owner's session (Claude Enterprise MCP tunnels)**

This retrospective follows an example organization with three active MCP tunnels in Claude Enterprise. Only an Owner's account was suspected; no cluster or host was.

**09:10.** The archive step of the compromise response directed the team to check each tunnel before archiving anything. Archiving is permanent, so only a tunnel with an unknown certificate or token would be archived.

**09:15.** The team secured the Owner's account before looking at any tunnel, because the account comes first and the check of each active tunnel second.

**09:40.** The engineer printed the certificate authority (CA) fingerprint of every install. That included one install that had been stopped for weeks and two that shared a host, since both kinds count. A host that had been added to an existing install was listed under its first host's CA, which is the CA that it uses.

**10:20.** The Owner compared the list with each tunnel's page. All certificates matched. The second tunnel carried a token that no cluster or host used and that no Owner recognized. Meeting both conditions made it unknown.

**10:25.** The Owner revoked the token. Revoking did not close the matter: an unknown item calls for the compromised-tunnel response whether or not it is revoked. (The one exception to revoking covers certificates, when a running proxy might serve an extra CA with no recorded fingerprint. It did not apply.)

**10:30.** The team returned to the archive step that had sent them to the check and archived the second tunnel. Having failed once, that tunnel needed no second check.